**Counting CAs before you add an install**

How many certificate authorities (CAs) will a planned deployment put on a Claude Enterprise MCP tunnel? Count one for every install of the tunnel stack that has a setup token, where an install is the stack running on a single cluster or host. A lone Helm cluster with a setup token accounts for one CA, and another cluster with a setup token brings another. Compare the total with the tunnel's ceiling, which is the two-CA limit: no tunnel holds more than two.